**Q: I'm browsing an official MCP extension repo. Can I tell from the folders whether an extension is stable, and can I always trust that?**

In an official Model Context Protocol (MCP) `ext-` repository, the directory holding an extension's specification shows its lifecycle stage:

```
specification/experimental/
specification/beta/
specification/stable/
specification/archived/
```

The first three match the Experimental, Beta and Stable stages. The fourth, `specification/archived/`, receives extensions that were promoted into the core specification and extensions that have ended, so an archived extension wasn't necessarily abandoned.

The folders aren't the final word, though. Repositories that predate the lifecycle are still moving to this layout. For an extension's current stage, the tables on the MCP Extensions Overview page (modelcontextprotocol.io/extensions/overview) are the reference.